Patient safety and scientific integrity depend on getting AI adoption right, which makes the stakes in life sciences higher than almost anywhere else. That is one of several explanations for why many companies want AI but fewer feel ready to adopt it, as offered by Anthropic in its Enterprise AI Transformation Guide for Life Sciences.